**Telling tool calls apart in span messages**

Several Anthropic block types collapse into the same part on Claude API and Anthropic SDK OpenTelemetry spans, so extra fields help to separate them. Blocks of type `tool_use`, `server_tool_use` and `mcp_tool_use` all appear as `tool_call`. An MCP call is marked by `anthropic_mcp_server_name`. When a `tool_use` block names a toolset in `toolset_name` (`computer` is one), its part carries `anthropic_toolset_name`. Results merge too: `tool_result`, `mcp_tool_result` and server tool results like `web_search_tool_result` are all written as `tool_call_response`.